**Identical routes and portable sessions: why an MCP tunnel asks for both**

Two conditions apply once a Claude Enterprise MCP tunnel is served by a second install of the tunnel stack. The routes have to match everywhere, and every MCP server has to handle a request whose session began by way of a different install. Both conditions trace back to delivery: the request may reach the first install or the second one. The component that receives it is the tunnel client, and whichever one is connected can do so.